A home-repair app fetches one contractor quote per tool call and then has Claude compare the latest six. In long sessions, after old tool output is trimmed on the server, only three quotes remain visible for the comparison.

That number is the default of `keep`, an option of tool result clearing (`clear_tool_uses_20250919`). The strategy belongs to context editing, which is in beta on the Claude API under the header `context-management-2025-06-27`. When it activates, the API removes the oldest tool interactions first and preserves the newest. `keep` sets how many recent pairs of tool use and result survive, and without it the count is 3 tool uses. Raising the value to six retains the latest six pairs:

```python
context_management={
    "edits": [
        {
            "type": "clear_tool_uses_20250919",
            "keep": {"type": "tool_uses", "value": 6},
        }
    ]
}
```

The application itself still holds the full, unmodified history.